Arrays, objects and any mixture of the two can be assembled from ordinary `java.util.List` and `java.util.Map` values when a Claude API request built with the Anthropic Java SDK needs free-form JSON. The array `["Hello", "World"]` starts as `List.of("Hello", "World")`, and the object `{ "a": 1, "b": 2 }` starts as `Map.of("a", 1, "b", 2)`. Collections inside collections give arbitrarily nested JSON:

```java
// { "a": [1, 2], "b": [3, 4] }
JsonValue complexValue = JsonValue.from(Map.of("a", List.of(1, 2), "b", List.of(3, 4)));
```

In every case the collection is passed to `JsonValue.from(...)`, defined on `com.anthropic.core.JsonValue`.